PDF summarization with Claude starts with uploading a PDF, which Claude then processes and summarizes. The purpose is to make the document's contents easier to digest. The capability appears in the evaluation answers of the Claude Cookbook guide "Retrieval augmented generation" (July 2, 2024), where the generated answer and the reference answer both centered on uploading PDFs and having Claude summarize them.